To turn a user's preferences into a plugin settings file, a Claude Code command has two jobs: collecting the preferences and saving the file. One example command handles the first with the AskUserQuestion tool and the second with the Write tool, and names both in the frontmatter at its top:

```yaml
allowed-tools: ["Write", "AskUserQuestion"]
```

The same frontmatter summarizes the purpose as `description: "Create plugin settings file with user preferences"`. These lines open `create-settings-command.md`, from the plugin-settings skill of the plugin-dev toolkit in Anthropic's claude-plugins-official repository.